When a team calls Claude from its AWS account, Anthropic has no way to tell that the account belongs to an organization approved for a program such as the Cyber Verification Program. The organization closes this gap by proving that it administers the account, after which its programs can apply there. On Claude Platform, an AWS account, Google Cloud project, or Azure subscription with this proof is called a linked cloud account.